`VideoRenderer::renderFrame` draws a Zoom Video SDK frame in the Linux GTK example of the partner-built Zoom plugin. It takes the YUV data with a width and height and hands the data directly to `SDL_UpdateYUVTexture`, since SDL performs the color conversion. The class keeps `SDL_Window`, `SDL_Renderer` and `SDL_Texture` pointers as members (`m_window`, `m_renderer`, `m_texture`). After the texture is updated, three calls put it on screen:

```cpp
SDL_RenderClear(m_renderer);
SDL_RenderCopy(m_renderer, m_texture, nullptr, nullptr);
SDL_RenderPresent(m_renderer);
```